An online bookshop runs a scheduled inventory report through Claude Managed Agents. The developer wants to retire the old agent behind it but keep the report running, and he is about to run `terraform destroy` on the agent alone.

That would take the report down too. In the Anthropic Terraform provider, destroying an `anthropic_beta_agent` archives the agent permanently, and the agent's deployments are archived with it. To keep the deployment, he has to move it to a new agent first, and only then destroy the old agent.

If the shop later drops the report altogether, destroying the `anthropic_beta_deployment` resource is the direct route: the deployment is archived permanently, which ends its schedule. Both resource types call a beta API. Some of the provider's resources also have deletion protection, on by default, and while it is on, `terraform destroy` stops with an error instead.